Kenji runs research tooling for a travel agency, where a browser session often has several tabs open. Reviewing one drag action, he notices that it names no tab at all, and he wonders where it will land.

It lands in the active tab. In the Claude beta Messages API, the inputs of the browser actions `left_click_drag` and `left_mouse_down` both accept an optional `tab_id`, a string or null, that names the tab to act on. When the field is omitted, the action defaults to whichever tab is active. To aim at a different tab, the input includes the field, as in this `left_mouse_down` input with a placeholder value:

```json
{
  "target": {"type": "coordinate", "x": 90, "y": 140},
  "tab_id": "example-tab-id"
}
```

The `list_tabs` action reports the tab_id of each open tab.